**The cloud admin ran the setup. What finishes the job?**

At a real-estate listings company, the Azure admins have run the commands that a developer sent them to connect a subscription to the company's Anthropic organization. The developer clicked **I've granted access** and wants to know how to complete the connection and confirm that it worked.

Linking a cloud account ends in Anthropic's Verification Portal, whether the account is on AWS, Google Cloud, or Microsoft Azure:

1. Click **Verify**. Verification checks for exactly the setup that the portal showed.
2. When the portal says that the account is linked, follow any further prompts.
3. Click **Done**.

**Done** opens the account's page, where the status reads **Linked**. That status is her confirmation. Any other status, or an error, has its fix in Anthropic's troubleshooting page for linked cloud accounts.